**Review checklist: installing the Anthropic Terraform provider**

A reviewer reading a configuration that uses the Anthropic Terraform provider can check the installation details against the declaration in the provider's README:

```hcl
terraform {
  required_providers {
    anthropic = {
      source  = "anthropics/anthropic"
      version = "~> 0.5.1"
    }
  }
}
```

**Check the address.** The `source` argument should read exactly `anthropics/anthropic`, with an "s" on the first word and none on the second. No other source address is official. The address matters because a provider runs with access to the user's Anthropic credentials, and a provider installed from a different address could read those credentials.

**Check how it gets installed.** For any configuration that sets `source = "anthropics/anthropic"`, the command `terraform init` installs the provider from the Terraform Registry.

**Check the version line.** The getting-started example places `version = "~> 0.5.1"` next to the address, inside the `anthropic` entry of `required_providers`, which itself sits in the `terraform` block.

**Check the Terraform release.** The minimum is Terraform 1.0. If the configuration sets write-only secrets, the machine that runs it needs Terraform 1.11 or later. A reviewer should look for write-only secrets first and then compare the installed release with whichever of the two minimums applies.